**`UserProfileProgramStatus` (Claude API, User Profiles)**

`UserProfileProgramStatus` is a user profile's status in a program. In the Claude API, a user profile represents an end customer of a platform, and a program is a set of capabilities or exemptions that Anthropic approves for that entity.

```
UserProfileProgramStatus = "active" or "pending" or "rejected"
```

The type does not fix one meaning for these values. Each program's own `status` field says what they mean in that program.